Claude Tag, Claude as a member of a Slack workspace, can be checked in a channel with one quick test. After inviting Claude, tag it with a short question about the channel's recent work. The check passes when two things are true: Claude has replied in the channel, and its answer draws on something that was already posted there.